Students arriving at a weekend workshop on building quiz generators bring Macs, Linux laptops and Windows machines with Windows Subsystem for Linux (WSL). The instructor wants a slide that gets each of them ready to sign in to the Claude API from a terminal.

The tool they need is the `ant` CLI, which can be installed three ways:

```bash
# macOS, Linux, WSL
curl -fsSL https://platform.claude.com/install/ant.sh | sh

# Homebrew on macOS
brew install anthropics/tap/ant

# From source
go install github.com/anthropics/anthropic-cli/v2/cmd/ant@latest
```

The curl script covers all three kinds of machine in the room, so it goes at the top of the slide. Homebrew is an alternative for Mac users. The source route works for students with Go 1.26.11 or later. After any of the three, the next step is `ant auth login`.